**Q: I saw something called Context7 in the Claude marketplace. What does it actually do?**

Context7 is a plugin in the Claude marketplace that gives you Upstash's Context7 MCP server, which is built for looking up current documentation. When you use it, Context7 fetches documentation and code examples for a library directly from that library's source repositories and places them in the LLM's context, meaning the material the model has in front of it while it works on your prompt. The documentation is version-specific, so what arrives is tied to a particular release of the library rather than being a generic description. In short, it is a documentation lookup tool that feeds up-to-date reference material and sample code into your prompts.